**What did SEP-1330 set out to change, in short?**

Two things about enum schemas, the definitions of fixed value lists in the Model Context Protocol (MCP). First, the proposal, created on 2025-08-11, called for deprecating `enumNames`, a non-standard property that supplied display names for enum values, and moving to patterns that comply with JSON Schema. Second, it added multi-select enum schemas next to the single-choice ones, so that a user could pick several values. The new schemas were validated against the JSON specification. SEP-1330 is Final and records the design as accepted, so later changes are found in the current MCP specification and its changelog.